Podcast show notes are the job of a small tool that a producer is scripting in bash. She has her Claude API secret and a JSON body ready, and has been guessing where the secret belongs: in the URL, or perhaps as a field next to the model name.

Neither guess is the place. A raw HTTP request to the Claude API authenticates through a header named `x-api-key`, whose value is the API key itself. With cURL, she exports the key as `ANTHROPIC_API_KEY` and lets the shell fill it into the header. The required `Content-Type` and `anthropic-version` headers travel with it.

```bash
export ANTHROPIC_API_KEY="your-api-key"

curl https://api.anthropic.com/v1/messages \
  -H "x-api-key: $ANTHROPIC_API_KEY" \
  -H "Content-Type: application/json" \
  -H "anthropic-version: 2026-10-21" \
  -d '{"model":"claude-opus-5-6","max_tokens":16000,"messages":[{"role":"user","content":"Outline show notes for an episode on urban beekeeping."}]}'
```

A key scoped to the whole organization additionally needs `anthropic-workspace-id` on this request.